**`invalid_request_error` or `not_found_error`: the Covered Model split**

`invalid_request_error` (HTTP 400) and `not_found_error` (HTTP 404) are the two ways the Claude API refuses a request to a Covered Model when the data retention configuration doesn't meet that model's requirement. Covered Models need 30-day data retention unless the organization qualifies for zero data retention with them. The 400 comes from Claude Fable 5, Claude Fable 5.1, Claude Fable 5.2 and Claude Opus 5.6. The 404 comes from Claude Mythos 5, Claude Mythos 5.1 and Claude Mythos 5.2, where it can also mean that the organization lacks access to the model.